**How to reply when Claude requests a quick lookup and a slow export together (Claude API, Python SDK)**

A reporting agent on `claude-opus-5-6` has two custom tools: `get_account`, which returns at once, and `export_report`, which needs minutes. When one response calls both (parallel tool use), the export can be made async. With async tools, your application acknowledges a slow call now and sends its outcome later. You need a model that supports async tools, your own tool loop and the latest SDK version.

1. Put the wait tool in `tools` from the conversation's first request. It lets Claude wait for a result, and adding it later affects prompt caching and preserved thinking.

```python
wait_tool = {"type": "wait_20261101", "name": "wait"}
```

2. Answer both calls in one user message, and mark only the slow one as running. Its `content` should say that the work is unfinished.

```python
reply = {
    "role": "user",
    "content": [
        {
            "type": "tool_result",
            "tool_use_id": "toolu_01",
            "content": "Account 88: active.",
        },
        {
            "type": "tool_result",
            "tool_use_id": "toolu_02",
            "content": "Started export 7. It is still running.",
            "status": "running",
        },
    ],
}
```

The lookup's result has no `status`, so that call is closed. The export's call stays open for more results.

3. If Claude calls `wait`, leave that call unanswered until the export finishes. Then send a result for `wait` together with a second result for `toolu_02` that holds the outcome. If you set `max_wait_seconds`, apply the limit yourself, because the API only tells Claude the value.

4. Keep `export_report` defined, since a call whose tool the request no longer defines can't be async.

While the export runs, Claude can call a risky tool, such as a payment, before an approval has passed. Enforce such approvals in your own code.